**Preparing a Slack channel for Claude from code**

Getting Claude working in a Slack channel takes two separate acts. A person in the channel adds Claude in Slack, and when the channel is private that has to happen before the API call. The API call registers the channel and its settings, using the IDs that Slack assigns to the workspace and the channel:

```json
{
  "slack": {"workspace_id": "T01ABCD2EFG", "channel_id": "C05HJKL6MNP"},
  "settings": {"enabled": true, "instructions": "Answer in the language of the question."}
}
```

That body goes to `POST https://api.anthropic.com/v1/organizations/claude_tag/slack_channels`, the channel setup request of the Claude Tag API, a beta on the Claude Enterprise plan. Sending it never adds Claude to the Slack channel itself.